**First day with the computer toolset here. How can my code tell that Claude wants something done on the desktop instead of just answering?**

Check `stop_reason`. With `computer_toolset_20260801` in a Messages API request, a response in which Claude acts on the desktop has a `stop_reason` of `tool_use`. Its `content` holds one or more `tool_use` blocks. Each block's `name` is a member tool, meaning one of the toolset's individual actions such as `screenshot`, `left_click` or `type`, and each carries `"toolset_name": "computer"`. A block from a Claude Opus 5.6 response might look like this:

```json
{
  "type": "tool_use",
  "id": "toolu_017nJn3RgSCkTMwuZDb4uUov",
  "name": "screenshot",
  "toolset_name": "computer",
  "input": {}
}
```

A `text` block can sit in the same response ahead of the calls, so the presence of text doesn't mean that the task is finished.